**Worked example: sorting three Unity proposals**

Suppose a studio brings three Unity project ideas to the Zoom plugin, the partner-built Claude plugin in Anthropic's knowledge-work-plugins repository that helps plan, build and debug Zoom integrations. Each idea can be read against the high-level Unity scenarios in the plugin's `video-sdk` skill, which cover uses of the Zoom Video SDK.

The first proposal is an online gathering held in a Unity scene that displays the client's brand. This fits the interactive virtual events scenario, which describes scene-based sessions with branded interaction elements. The plan for it would also list runtime participant controls and custom overlays, since the scenario includes both.

In the second proposal, a support agent leads a customer through a guided Unity environment. The matching scenario is the support walkthrough space, built on co-presence: agent and customer occupy the environment together. Scene state in this scenario is tied to the roles of session participants, so the studio would plan the scene around who is the agent and who is the customer.

The third idea feeds the session's media into the studio's own rendering pipeline for a mixed-reality workspace. It corresponds to experimental mixed-reality collaboration, where session media is integrated with custom rendering pipelines. This scenario carries a requirement that the other two do not state. The wrapper's feature parity may be incomplete, meaning that it may lack some features, and the design needs an explicit fallback for that case. The studio would write the fallback into its plan alongside the rendering work.